A contractor on a short migration job would rather not set up a background build script and asks whether she can run each compile herself. The survey build prompt in Anthropic's Claude Code Migration Kit (`05-survey-build.md`) allows it as a zero-setup fallback. Each round, the human runs:

```
[build command] 2>&1 | tee migration/build-output-rN.txt
```

This produces the same numbered files as the preferred `scripts/build_daemon.sh`, under the same contract: fixers, the agents that patch errors, read those files and never run the compiler.

The prompt also reports a limit. An earlier run, called Run 3, ran this step with the human relaying every build by hand, which the prompt describes as "fine for 2 rounds, not for 50." If she expects many rounds, that report points her toward the daemon.